The Fireflies connector for Claude supplies a user's Fireflies meetings from Zoom, Google Meet, Microsoft Teams and more. For those meetings Claude can get full transcripts with speakers and timestamps, AI summaries, action items, soundbites and meeting analytics. The connector's coverage includes meetings that are still in progress, not only ones that have ended.